# Postmortem: sign-in failed on a tunneled server with split metadata

**Summary.** Members of a Claude Enterprise organization could not finish signing in to a new custom connector served through an MCP tunnel on Kubernetes. This account is illustrative.

**Background.** The MCP server's OAuth authorization server ran inside the company network. An internal authorization server, or one whose source-IP allowlist blocks Anthropic, falls into one of three cases:

| Authorization server has | Action |
| --- | --- |
| No route on the tunnel | Set up OAuth sign-in instead of the standard add-connector steps |
| A route, no split metadata | Set the **Tunnel OAuth configuration** instead of the standard steps |
| A route and split metadata | Check `authorization_servers`, then use the standard steps |

The team had a route and had published split metadata, so the third row applied. Nobody performed the check.

**Investigation.** The engineer searched the log of `mcp-proxy`, the tunnel stack's proxy, for `request completed`. In these lines, `request_host` holds the connector's hostname and `status` holds the MCP server's response. The matching lines showed `401`. That status is normal before sign-in, so it did not identify a fault by itself. No `200` or `202` ever appeared, and one of those two at the time of a tool call is what shows a working tunnel.

**Cause.** The MCP server's `/.well-known/oauth-protected-resource` document did not list the hostname of the authorization server's route in `authorization_servers`. Sign-in can fail when that hostname is absent.

**Fix.** The engineer edited the document to include the route's hostname. A member clicked **Connect**, signed in, and asked Claude to use a tool, and the log showed `200` for the connector's hostname.

**Process change.** The field is now checked before an Owner is asked to add a connector in the third case.